A wedding-speech coach built in Ruby assembles each request from pieces that vary by user, so its developer keeps editing the code that decides which block gets the cache marker. They would prefer not to pick a block at all.

Prompt caching on the Claude API offers a shortcut for this. Besides being set on an individual block, `cache_control:` can be passed as a top-level argument of `messages.create` in the Anthropic Ruby SDK. It is then placed automatically on the last cacheable block:

```ruby
message = client.messages.create(
  model: :"claude-opus-5-6",
  max_tokens: 16000,
  cache_control: { type: "ephemeral" },
  system_: [{ type: "text", text: coaching_guide }],
  messages: draft_history
)
```

This example uses Claude Opus 5.6, and none of its blocks carries a marker of its own. The placement code can be deleted, and `message.usage.cache_creation_input_tokens` together with `message.usage.cache_read_input_tokens` verifies the hits.